Looking up a U.S. motor carrier, reading its CSA safety scores, confirming its insurance and adding it to a FlitIQ pipeline can all be done inside Claude by people who hold a FlitIQ Pro or Team subscription. The Claude marketplace plugin that offers these four tasks is called FlitIQ — FMCSA Carrier Intelligence.